At a logistics company, a shell script at the top of each GitHub Actions job checks the branch name and exits before any Claude API call if the branch looks wrong. The engineer who wrote it would rather have the decision made when the job authenticates.

Workload Identity Federation (WIF) places that decision in a federation rule on the Anthropic side. In WIF, a workflow run obtains a signed identity token from GitHub and exchanges it for a short-lived Anthropic access token. The rule determines which runs can authenticate by comparing the token's claims with the values it specifies. It matches the `sub` claim, which encodes repository and trigger, and other claims such as `repository_owner` and `ref`.

A rule for the main branch can contain this `match` block:

```json
{
  "subject_prefix": "repo:your-org/your-repo:ref:refs/heads/main",
  "audience": "https://api.anthropic.com",
  "claims": { "repository_owner": "your-org" }
}
```